**Snyk Security plugin for Claude: how many kinds of scan?**

Five. The Snyk Security listing in the Claude marketplace gives these supported scanning types:

- SAST, or Static Application Security Testing, for source code.
- SCA, or Software Composition Analysis, for open source dependencies.
- IaC, or Infrastructure as Code, for cloud infrastructure misconfigurations.
- Container Security, for container images.
- SBOM/AIBOM, for Software Bills of Materials and AI Bills of Materials.

SBOM and AIBOM share a single entry in the listing, which is why the count comes to five.